Days instead of months is the time Anthropic predicts entrepreneurs will need to turn an idea into a deployed application by using agents. The same forecast holds that long-running agents will make previously non-viable projects feasible and will systematically clear years of accumulated technical debt by working through backlogs that nobody had time to address. Both predictions, on the economics of software development and on the path to market, are in Anthropic's 2026 Agentic Coding Trends Report.